**Extracting order data in a fixed shape**

An application that turns order emails into JSON may once have started Claude's reply for it to force the format. On Claude 4.6 and later models and Claude Mythos Preview, that last-turn prefill is unsupported. A reasonable first step is to spell out the required structure in the prompt and add retries, since newer models reliably match even complex schemas on instruction. Claude Platform also has a feature designed for exactly this purpose of holding a response to a given schema: structured outputs.